A developer at a recipe website wants one extraction tool for Claude on Amazon Bedrock that can return ingredients today and cooking times tomorrow. He doesn't know how to define a tool's input without listing every field in advance.

Flexible tool extraction solves this with a generic tool named `to_json`. A tool's input schema describes the data that the tool accepts, and this one is deliberately open. It sets `"json"` to type `"object"` and sets `"additionalProperties"` to `True`, written in Python as:

```python
"json": {"type": "object", "additionalProperties": True}
```

Because additional properties are allowed, the tool accepts any JSON. The developer names the exact fields, such as ingredients or times, in the prompt instead. He should expect results that are not quite as good as those from a dedicated schema.